**Should unreadable advice be filtered out of history?**

An advisor such as Claude Opus 5.6 returns its output under `encrypted_content`, which application code cannot read and can only replay. That might look like something to strip before the next turn, but multi-turn use of the Claude API advisor tool (beta `advisor-tool-2026-03-01`, in which one model consults another) calls for sending everything back. The next request's `messages` should receive the complete `response.content` of the previous turn, so the blocks that carry the advice, named `advisor_tool_result`, stay in.